**Newer model, wider routing choices, right? I expected Claude Opus 5.6 to match everything 5.5 offers on Bedrock.**

In Anthropic's table for Amazon Bedrock's `bedrock-runtime` endpoint, it goes the other way. Claude Opus 5.6 (`anthropic.claude-opus-5-6`) takes just two routing prefixes, `global` and `us`, and the same holds for Claude Sonnet 5.6 (`anthropic.claude-sonnet-5-6`). The 5.5 pair has the full set: Claude Opus 5.5 (`anthropic.claude-opus-5-5`) and Claude Sonnet 5.5 (`anthropic.claude-sonnet-5-5`) each take `global`, `us`, `eu`, `jp` and `au`. A config using `jp.anthropic.claude-opus-5-5` therefore has no listed 5.6 counterpart with that prefix. AWS adds prefixes over a model's life, so check AWS's Anthropic model cards for the present list.